An artifact made in a claude.ai conversation and an artifact published by Claude Code follow the same organization setting for connector calls, the requests through which a page pulls data from MCP connectors. A Team or Enterprise Owner who changes that setting with Claude Code in mind therefore changes it for conversation artifacts too. The shared switch is **Enable artifact connectors**, located in claude.ai under **Organization settings > Capabilities**.